`optimizing-for-cost-and-intelligence` is the URL slug of the Claude Platform Cost Optimization page, so the full address reads `https://platform.claude.com/docs/en/about-claude/models/optimizing-for-cost-and-intelligence.md`. The page compares cost per task across effort levels and across models. It also covers measured cost levers, the savings that come from caching and from batching, budget controls, and guidance on using multiple models.